Holding projects built with AI to the same standard as the rest of what an organization ships is the stated reason for a set of governance features offered through the Claude Marketplace. Audit logs, role-based access, single sign-on (SSO) and what the listing calls "enterprise-grade security" make up that set. The product that provides them, by its listing's account, is Netlify Enterprise.